A Claude Code user who wants a hook to react whenever a turn gets cut off, and to know whether a person, another session or the system was the one that stopped it, has an event built for that. It shipped on December 3, 2026 in Claude Code 2.1.335 and is named `Interrupt`.